Two tasks sit on Amara's list as a wedding planner. She has a rough idea for a brand-new questionnaire about guests' meal preferences, and she has last season's client feedback form, whose questions are in an awkward sequence and whose look needs refreshing.

Jotform's Survey Builder plugin for Claude treats these as separate jobs. For the meal questionnaire, which does not exist yet, the right component is `create-survey`: it creates a new styled survey from an idea. For the feedback form, the plugin's listing directs users to `edit-survey`, which is for an existing survey and changes its questions, order or design. The deciding question is whether the survey already exists. Amara uses `create-survey` for the new one and `edit-survey` to reorder and restyle the old one.